**Q: We use a channel rule to set the environment in Claude Tag, yet some channels aren't running on it. How do I track this down?**

Open the affected channel's page first. When a channel rule sets the environment, the line under **Environment** names that rule. Two kinds of channel don't use it: Slack Connect channels and channels with channel-only access, so check whether your odd ones out fall into either group. For any other channel, open the rule from the **Channels** tab and look for a warning on its page. If the page warns that the environment no longer exists or is limited to some members, choose another environment or select **Inherit**.